The file `data/tls.crt`, relative to the deployment directory, is where a Docker Compose install of a Claude Enterprise MCP tunnel keeps its server certificate. Print the expiry date on every host:

```bash
sudo openssl x509 -in data/tls.crt -noout -enddate
```

With a setup token or your own certificate authority (CA), only the first host renews, following the daily schedule from setup. Added hosts receive a new certificate only when you copy it over.